**What should happen when a `notifications/cancelled` comes in with an ID I don't recognize, or the message is garbled? I assumed I should raise an error.**

Ignore it. In the Model Context Protocol (MCP) specification, version 2026-07-28, invalid cancellation notifications SHOULD be ignored, and three kinds count as invalid: those with unknown request IDs, those for requests that have already completed, and malformed notifications.

The reason is that notifications are "fire and forget", and ignoring bad ones preserves that nature. It also leaves room for race conditions in asynchronous communication. A cancellation for a finished request, for example, can occur simply because network latency delayed the notification until after processing ended.